# Memo: where extra effort pays off on Claude Sonnet 5.5

To the platform team, on setting effort (the control for how much Claude Sonnet 5.5 thinks) for our three workloads.

**Quarterly report charts.** Spend on tools before effort. When the model can crop, zoom or run code on a dense chart, its accuracy rises at any effort level, and the tools help more than a higher setting does. Testing found `high` with tools ahead of `max` without them, for a fraction of the cost.

**Mechanical drawings.** Here tools and effort depend on each other. The same tools help Claude Sonnet 5.5 with technical drawings only from `high` upward, and most at `xhigh` and `max`. Running this workload at `medium` would give us no benefit from the tools.

For both image workloads, a working tool definition exists in the cookbook's crop tool recipe: https://platform.claude.com/cookbook/multimodal-crop-tool.

**Small code fixes.** If we run these at `low`, we should watch verification. Claude Sonnet 5.5 generally checks a change before reporting it, yet at `low` it sometimes doesn't; uninstalled dependencies, for example, can lead it to skip the tests. The evidence is a transcript that declares completion and contains no test or build output. If we see that, the remedy is a system prompt paragraph that requires running the project's tests, type-checker, build, or the changed command itself first. At `low`, that paragraph makes skipped and superficial checks rare. Task quality shows no measurable change, and cost per task goes up only slightly.